Priya runs IT for a diagnostics lab on Claude Enterprise. The Primary Owner has just applied the setting for organizations that handle protected health information under a Business Associate Agreement with Anthropic. Priya assumes every cloud feature is now off, until a developer mentions that his still seem to work.

Both outcomes are possible under the unified HIPAA configuration. Applying it can turn off Claude Code cloud sessions, cloud scheduled tasks, and Remote Control, but any that were already on and available to members can stay on. After applying, all three toggles need checking, and any that the lab's policies don't allow should be turned off:

* **Cloud sessions** and **Remote Control** are at **Organization settings > Claude Code** (claude.ai/admin-settings/claude-code).
* **Scheduled tasks** is at **Organization settings > Capabilities > Automation** (claude.ai/admin-settings/capabilities).